A property-management assistant in Go is getting one more Anthropic-defined tool, which comes in two variants, regex and BM25. The developer writes `{}` as for the tools already in place, and a colleague points out that a value is missing.

These are the two tool-search params of the Anthropic Go SDK. Unlike the other Anthropic-defined tools, whose `Name` and `Type` marshal correctly from zero values, they have a `Type` that is a string enum and must be set. Each variant has its own constant:

```go
regex := anthropic.ToolSearchToolRegex20251119Param{
    Type: anthropic.ToolSearchToolRegex20251119TypeToolSearchToolRegex20251119,
}
bm25 := anthropic.ToolSearchToolBm25_20251119Param{
    Type: anthropic.ToolSearchToolBm25_20251119TypeToolSearchToolBm25_20251119,
}
```

Note the underscore in the BM25 names, `Bm25_20251119`, which the regex names lack. The chosen param is then wrapped in a `ToolUnionParam` with its matching `Of*` field before it joins the `Tools:` slice.